Lucia has Claude Code working through a cleanup in auto mode. One task is to change a field in the metadata block at the top of a file, and that edit fails. Claude tries again and it fails again.

That block at the top is the file's frontmatter, and the file is one that Claude Code treats as protected. In auto mode, such an edit can fail with:

```
This edit changes the frontmatter of a protected file
```

If the edit keeps failing, the fix is to edit the protected file's frontmatter yourself. After the repeated failures, Lucia stops asking Claude to retry. She opens the file in her own editor, changes the field by hand, saves it, and has Claude Code continue with the remaining cleanup tasks.